The working folder in Claude Cowork serves as both reference and destination during retro prep. It should hold three things: the retro template, the running action-items list and last sprint's retro. Claude reads the format from those files and writes the new sprint retro and the on-call handoff back into the folder, so both documents live next to their predecessors. An example folder, `Platform / retros / 2026-sprint-08`, contains `retro-template.md`, `sprint-07-retro.md` and `retro-action-items.md`.